**Five mistaken beliefs about the `anthropic` Python SDK 1.x**

**"Without the deprecation warning, my `isinstance(x, anthropic.Stream)` check must be fine."** The `DeprecationWarning` came from a 0.x shim that let the check match objects from the `client.messages.stream()` helper. Both were removed together, so on 1.x the check returns `False` for those objects, and so does one against `AsyncStream`. Test for `anthropic.lib.streaming.MessageStream` or `AsyncMessageStream`.

**"Any compaction threshold carries over."** When the beta tool runner moves to server-side compaction, the 0.x `context_token_threshold` becomes the trigger's `value`, but the API accepts nothing under 50,000. Smaller numbers are raised to 50,000. The setting travels with `betas=["compact-2026-01-12"]`:

```python
context_management={"edits": [{"type": "compact_20260112", "trigger": {"type": "input_tokens", "value": 100_000}}]}
```

**"Server-side compaction asks nothing of my loop."** A loop around `client.beta.messages.tool_runner()` that rebuilds `messages` on its own has to append the entire `message.content`, including the compaction blocks.

**"A streaming upload is a request body, so it goes in `body=`."** On `client.get`, `post`, `put`, `patch` and `delete`, `body=` is JSON-serialised every time. The iterator that supplies a streaming upload is passed as `content=`.

**"A schema dict on `beta.messages.create()` can only be ported one way."** A 0.x call with `output_format={"type": "json_schema", "schema": Order.model_json_schema()}`, where `Order` is a Pydantic model, has two valid replacements:

```python
client.beta.messages.create(..., output_config={"format": {"type": "json_schema", "schema": Order.model_json_schema()}})
client.beta.messages.parse(..., output_format=Order)
```

The first keeps `create()` and nests the dict under `format`. The second hands the class to the `parse()` helper and is usually preferable.